**Q: I use Claude Code with an API key. Is it right that I can now get the one-hour cache that subscribers have? And do subagents pay for my context twice?**

You're right about the first part. Developers on API keys and cloud providers can now set a one-hour cache lifetime in Claude Code, which subscribers already had. As for subagents, forked ones start from the parent's cache instead of paying for the same context again. Anthropic described both changes as making the cache more useful for longer-running and delegated sessions, and it recommends the one-hour lifetime for long sessions on an API key or cloud provider.